**Does Anthropic hold on to anything about our Safety Cases on its side? I thought customer-owned storage meant nothing stays with them.**

It does keep something. With Enterprise Frontier Safeguards (in beta), Anthropic maintains its own record of Safety Correspondence, meaning Safety Cases, Safety Notices, and your Safety Case Responses. This holds wherever your Safety Cases are delivered, so sending them to a bucket in your own cloud account doesn't remove that record.

Authorized Anthropic personnel can read it. The record doesn't contain prompts or responses, just as Safety Correspondence in general never contains them.